Two oddities show up in the logs of Farah's invoice-reading job. Some calls to Claude end at once with status 408 and are never attempted again. On other calls, the response says when to come back as a calendar date and time, and the job seems to ignore it. The job runs version 0.3.13 of the Anthropic Python SDK.

Both cases were addressed in version 0.3.14, released on 2023-10-11. That release made the client retry on 408 Request Timeout, the HTTP status for a request that timed out. It also made the client handle a `retry-after` header given in a date format; `retry-after` is the response header that tells a client when to try again. Farah needs no wrapper code for either case. Upgrading the Anthropic Python SDK to at least 0.3.14 brings both behaviors into the client.